Amazon Bedrock, Amazon Bedrock (bedrock-runtime), Claude Models on Google Cloud (Google managed), and Microsoft Foundry share one OpenTelemetry profile for Claude. Each of these four platforms lists the Messages API as Available on all models, and none has an entry for Managed Agents. OpenTelemetry is a vendor-neutral standard that lets a team view traces, the full records of requests, in the observability platform it already has. On these four, the listed tracing scope is Messages API traffic.